**I build fairly involved GitHub automations. Can I get machine-readable results out of Claude Code Action, or only prose?**

Machine-readable results are available through the structured outputs feature of Claude Code Action. With it, you get validated JSON results, and those results automatically become GitHub Action outputs. The README for anthropics/claude-code-action presents the feature as meant for complex automations. Two properties matter for your case: the JSON is validated, and the conversion into action outputs happens automatically, without a separate step from you to turn the results into outputs.